**Q: The JupiterOne connector for Claude is just a lookup tool, right? It answers questions about assets but can't create anything?**

No, it can create things as well as look them up. The JupiterOne connector for Claude works in natural language with JupiterOne's graph of cloud resources, identities, devices and vulnerabilities, and its Claude marketplace listing names six activities. You can run J1QL queries against your asset inventory, explore entity types, triage active alerts, create and evaluate detection rules, review integration ingestion status, and build dashboards. Creating detection rules and building dashboards both go beyond lookup, and the tool list includes `create-inline-question-rule` and `create-dashboard`. The listing states that every action runs with your existing JupiterOne user permissions.